**Q: Can I take any access token from Claude Platform OAuth and use it for billing? For example, reuse one customer's token for another, or bill with the token I got when someone signed in?**

Neither works. In Claude Platform OAuth (beta), a customer's access token can bill only that customer. It belongs to the connection that ties their Claude organization to one of your user profiles, so a token from customer A can't put charges on customer B.

An access token from a sign-in connection can't bill anyone at all. A sign-in connection ties a person's Claude account to your app, and its token can't even bill the person who signed in.